Defining rules is the verification approach that Anthropic ranks first in its September 2025 Claude Agent SDK article. The best form of feedback, it says, is to provide clearly defined rules for an output and then explain which rules failed and why. Its email agent example has two checks. One tests whether the email address is valid and throws an error if it is not. The other tests whether the user has emailed that address before, and its outcome is a warning.